An inventory report for a biotech company lists the Slack channels set up with Claude, but it keeps coming out shorter than the admins expect. The code stops fetching as soon as a response has fewer items than it asked for, a habit carried over from another service.

That stopping rule is wrong for the Claude Tag API, the beta API for Claude Enterprise organizations that manages Claude Tag in Slack. A page of channels can contain fewer channels than `limit`, or be completely empty, and still carry a cursor pointing to more results.

The cursor is the only signal to trust. After each response, the report should check `next_page`. If it holds a value, that value goes unchanged into `page` on another request, however few channels arrived. The list is finished when the JSON shows `"next_page": null`.